**`auto_stop` false shifts the stop to the sandbox**

`auto_stop` (TypeScript: `autoStop`; Go: `AutoStop`) should be false on an SDK work poller whose loop starts a sandbox for each claimed item and goes on without waiting. This applies to self-hosted environments in Claude Managed Agents (beta). With the poller no longer posting stop signals, the duty passes to the worker inside the sandbox, which must post the stop when the session's work ends. Both `ant beta:worker run`, the CLI command that handles one claimed session and exits, and `EnvironmentWorker`'s `handle_item()` method already do that.